Priya runs a small bakery's ordering system, and a friend told her about a Claude add-on that looks for trouble before it arrives. She couldn't remember its name or who made it, and she wanted to know what she would be adding.

The add-on is What If the Lookout Built This, a plugin listed in the Claude marketplace at claude.com/marketplace/plugins/what-if-the-lookout-built-this. The listing credits it to Lex from SigmaStudioz. Under "What's included", it shows one item, a skill named what-if-the-lookout-built-this. The skill's description begins, "Find the early-warning signal before the damage lands." To get it, Priya opens that page and selects "Add to Claude", which opens in a new tab.